**The switch that turns one call into many**

Ben has a working MCP Inspector CLI command that calls a tool on his Model Context Protocol (MCP) server once. Hoping for parallel traffic, he appended `--load-concurrency 20` and nothing else, which is not a valid combination.

The missing piece is `--load`. That flag tells the Inspector to load-test the tool instead of calling it once, and every other `--load-*` flag requires it. `--load` has requirements of its own: `--method tools/call`, plus either `--tool-name <name>` or a scenario, which is supplied with `--load-scenario`.

Ben's corrected command has all the parts:

```bash
mcp-inspector --cli <server> --method tools/call --tool-name search \
  --tool-arg query=mcp --load --load-concurrency 20
```

Since he sets neither a duration nor a request count, the run stops starting calls after the default 10 seconds.